A support engineer named Tomás gets a bug report from a tester of a music-lesson app: joining a meeting failed, and the log shows only a bare number passed up from the phone's native code. He needs to know where to look up what that number means.

The app uses the Zoom Meeting SDK for React Native. The architecture notes in the partner-built Zoom plugin, in the anthropics/knowledge-work-plugins repository, state that numeric error codes from native must be interpreted by platform docs, meaning the iOS or Android documentation.

The reason is that `@zoom/meetingsdk-react-native` is a wrapper around Zoom's native Meeting SDKs, and the code originates in the native side of that stack. Tomás first asks which phone the tester used. For an iPhone he reads the number against the iOS documentation, where the native SDK is MobileRTC. For an Android phone he uses the Android documentation, where it is ZoomSDK.